**Surely the smoothest join is to grab the final frame of one clip and feed it in as the starting image of the next. Does QuickDesign do that?**

It doesn't. The QuickDesign UGC video pipeline rejects that technique, which it calls "last-frame-as-first-frame continuation". Its reasoning has two steps. Extracting the frame as a PNG is a re-encode that degrades color and sharpness. Seedance i2v, the image-to-video mode listed as `seedance-2.0-i2v`, then renders new video on top of the degraded frame, which compounds the loss. The pipeline recommends an angle-shifted nano-banana-2 reference instead: an edit of the reference image showing the same person from a new angle. That edit needs an identity check, since nano-banana-2 occasionally drifts the face on hard angle changes.